Dmitri's parsing code crashes on its first run. He assumed that asking for an environment's jobs would give him a bare JSON array, so his code tried to loop over the top level of the response and found an object there.

The beta List Work Items endpoint of the Claude API, `GET /v1/environments/{environment_id}/work`, returns a `BetaSelfHostedWorkListResponse` object. It has two fields. `data` is the list of work items, an array of `BetaSelfHostedWork`. `next_page` is a string or null, and it holds the opaque cursor for fetching the next page of results. With each item shortened, the shape is:

```json
{
  "data": [
    { "id": "id", "state": "queued", "type": "work" }
  ],
  "next_page": "next_page"
}
```

Dmitri changes his loop to iterate over `data`, and he types `next_page` as nullable so that a null value does not break his parser.